Two engineers on a chess-coaching app disagree about a test. One wants data on how much reasoning Claude Opus 5.5 loses when old games are trimmed from the chat, and the other wants a readable message to paste into the bug ticket.

`drop_block_probe.py` serves both. It replays a directory of captured Claude API requests, one conversation per file, against the preserved-thinking check, which ties each thinking block to the history that produced it.

```text
python3 shared/preserved-thinking-migration/drop_block_probe.py captures/ --yes --json probe.json
python3 shared/preserved-thinking-migration/drop_block_probe.py captures/ --yes --mode error
```

The first command replays in `drop_block` mode, where failing blocks are removed and reported, which is how dropped blocks are measured. The second uses `prefix_mismatch_behavior` "error", so a failing request is rejected with a 400 whose text usually ends by naming the first changed path. Both commands send billed `/v1/messages` requests.